**Q: I run a team that uses Claude heavily. Should I expect a beta or research preview feature to be as dependable as the rest of the product?**

Don't count on the same consistency. Performance and reliability may vary for Claude features labeled beta or research preview, because they haven't been through the level of polish that generally available features have. The two labels do carry different expectations. Beta features are further along in development and stable enough for regular use, though Anthropic is still refining them. Research preview features are at an earlier stage and offer a first look at something Anthropic is exploring. The caution about variable performance and reliability applies under both labels, so factor it in when deciding how much your team relies on such a feature.